Consider a Claude API agent that searches for files with one tool call and edits them with another. The developer would like Claude to be able to think between those calls as the loop proceeds. On supporting models, one request setting provides this interleaving automatically while leaving Claude to decide when and how much to think: adaptive thinking, written `thinking: {type: "adaptive"}`.